**Q: I evaluate model vendors for a living. On what grounds did Spring.new settle on Claude through Vertex AI?**

Spring.new, which lets business teams build custom applications from natural language prompts, evaluated multiple AI models before selecting Claude on Google Cloud's Vertex AI. Anthropic's customer story gives three reasons. The first was reliable code generation and tool execution, since Claude consistently delivered functional code for the company. Enterprise security and compliance came second, because running on Vertex AI provided the security that Spring.new's customers required. The third was performance and scalability, with infrastructure performance influencing the decision. The story does not name the other models evaluated or the Claude version involved.